`shared/secret-config.md` in the Claude for Manufacturing plugin has a heading, "Resolving a rate", that fixes the order in which the quote-build skill looks up a labor, burden or margin rate. The skill uses the `MFG_*` variable first, if that variable is set. Next comes a confirmed rate in the plant profile, followed by a placeholder in the same profile. The last step is nothing, and finding nothing blocks the cost line that needed the rate.